**Support reply: a form-driven provisioning job on the `ant` CLI**

Thanks for sending the script. Your job turns a web form into a JSON body with `gen.py`, creates a beta Managed Agents agent with Anthropic's `ant` CLI, and then stores a vault credential. Here is what to change.

The `Required flag` error you see comes from `python3 gen.py | ant ...`. It normally means `ant` did not pick up the piped body, leaving a required field empty. Supplying that field as a flag would hide the symptom without fixing it: once no required field is missing, `ant` sends the request minus the body and prints no warning. Capture the output first and send it afterwards:

```sh
body=$(python3 gen.py) && ant beta:agents create <<<"$body"
```

If `gen.py` fails, `&&` prevents the `ant` call.

The credential step needs a different form. Its required `auth` field holds a secret, and a here-string (`<<<`) can place the body in a temp file. Send the captured variable this way:

```sh
printf '%s' "$body" | ant beta:vaults:credentials create ...
```

No here-string temp file is involved, and should `ant` miss this body, it stops and nothing is sent.

Finally, the form text is outside your control. In a stdin body, `ant` treats a string that begins with `@` as a file reference and substitutes the contents of the local file it names. A visitor who types `@./notes.txt` would cause that file to be sent. Have `gen.py` escape a leading `@` in such strings, written `\\@` in JSON.